**I'm new to the claude-api skill's eval setup. Each of my test cases hands Claude a document to work from. Where do I record that document so it shows up with the case?**

A file that a case consumes is an input artifact, and it belongs on that case's row in `results.jsonl`, the results file your eval runner writes. Add an `attachments` array to the row:

```json
"attachments": [{"kind":"pdf","ref":"baseline/inputs/case_3.pdf","alt":"source doc"}]
```

Here `kind` tells the viewer what type of file it is, and `ref` is the path relative to the flow root, the eval's directory. The skill's full report viewer, `build-report.mjs`, renders input artifacts above the first user turn of the transcript. The lite report doesn't render attachments, so with it you open the path yourself.